**Keeping a running record of a matter's events (product-legal plugin)**

Every client engagement, or matter, in Anthropic's claude-for-legal product-legal plugin keeps a log that is only ever added to, with the newest item first. Its starting entry is dated and titled "Matter opened"; it notes that intake is completed, gives the slug, states the status as active, and preserves any early context that goes beyond `matter.md`. The log's header looks like this:

```markdown
# History: [Client] — [short description]

Append-only event log. Most recent at top.
```

The matter-workspace skill names this file `history.md`.